A junior backend developer has to give Zoom's event notifications somewhere to land, and he wonders what to do with event kinds his app does not care about yet.

The webhook handler example in the partner-built Zoom plugin (anthropics/knowledge-work-plugins) is an Express.js endpoint. It reads `event` and `payload` from `req.body` and switches on the event name. Shortened to one of its three named cases, it reads:

```javascript
app.post('/webhook', express.json(), (req, res) => {
  const { event, payload } = req.body;

  switch (event) {
    case 'meeting.started':
      console.log(`Meeting started: ${payload.object.topic}`);
      break;

    default:
      console.log(`Unhandled event: ${event}`);
  }

  res.status(200).send();
});
```

Events without a case are logged in the default branch. The call `res.status(200).send()` comes after the switch, so the endpoint always responds with 200 to acknowledge receipt, whether or not the event was handled. The plugin's `webhook-server.md` holds the full implementation.